**We pinned an older Sonnet version in our Claude Code allowlist. Will users see it in the model menu, or must they type the ID?**

On the Anthropic API, Claude Platform on AWS, Claude apps gateway, or an LLM gateway set through `ANTHROPIC_BASE_URL`, they will see it. When `availableModels` lists an Anthropic model ID that lacks a built-in row in the `/model` picker, Claude Code gives it a labeled row of its own. This applies to Opus, Sonnet, and Haiku versions.

Two caveats apply. The row doesn't appear if you set `replaceBuiltInOptions` in a `modelPicker` lineup. Before v2.1.199, typing `/model <id>` was the only way to select such an ID. Models the list excludes are hidden from the picker.